**Comparison: If-Match and If-None-Exist in FHIR**

The fhir-developer skill in Anthropic's Claude for Healthcare plugin describes two conditional operations for FHIR servers. Each relies on a request header, but they answer different questions.

| | If-Match | If-None-Exist |
|---|---|---|
| Purpose | Optimistic locking | Conditional create |
| Header value | An ETag (a version tag) | A search criterion |
| Example | `If-Match: W/"1"` | `If-None-Exist: identifier=http://mrn\|12345` |
| Outcome | A mismatch returns `412 Precondition Failed` | A match returns the existing resource with 200, and no match creates a new one with 201 |

If-Match can end in a refusal. When the client's value does not match, the correct answer is 412, and the skill names returning 400 in this situation as a common mistake. It makes a parallel point about validation: an invalid enum value calls for `422 Unprocessable Entity` rather than 400, and 422 also covers missing required fields.

Both outcomes that the skill gives for If-None-Exist are success codes, and the status tells the client whether anything new was created. The unescaped header reads:

```
If-None-Exist: identifier=http://mrn|12345
```

That criterion searches on `identifier`. In the skill's data type patterns, an Identifier consists of a `system` URL and a `value`, for example `{"system": "http://hospital.example.org/mrn", "value": "12345"}`. It differs from a Reference, which carries a `reference` field in `ResourceType/id` form together with a `display` field, as in `{"reference": "Patient/123", "display": "John Smith"}`.